**Comparison: reference proteins and helical de novo designs in the Binder Gauntlet back-tests**

The back-tests page of Binder Gauntlet (`backtests.md` in anthropics/life-sciences) computes descriptors for 24 public reference proteins, 16 of them marketed or clinical-stage, and describes how helical de novo miniproteins tend to compare.

| Property | Computed for the references | Expected of helical de novo designs |
|---|---|---|
| Isoelectric point (pI) | Nine of ten antibody-derived proteins are basic, at 7.9–9.2; brolucizumab, at 4.9, is the exception. Anakinra, ecallantide, desirudin and every de novo or scaffold reference are acidic, at 4.04–6.75. | A panel will usually sit with the acidic group. |
| Absorbance at 280 nm (A280), 1 mg/ml | Each has at least one Trp or Tyr. The anti-HER2 DARPin is weakest, at 0.23. | Designs often have neither residue, and routine A280 concentration measurement then fails. |

An acidic pI is therefore the ordinary result. The charge finding that merits attention is a design lying beyond every reference on its fraction of charged residues or on the size of a charged surface region. Large charged patches are a recognised flag for non-specificity and clearance in antibodies, although they are untested for miniproteins. The missing Trp or Tyr is described as trivial to design out at round one and a nuisance to discover at expression.

Two further rows show how the marketed or clinical subset compares with the whole panel. GRAVY, the mean Kyte–Doolittle hydropathy, spans −0.90 to 0.04 across all 24 and narrows to −0.77 to −0.11 across the 16. Interface area buried on the binder side spans 572 to 1,744 Å² for the 15 references with a complex structure, and 590 to 1,744 Å² for the 9 marketed or clinical proteins among them. Reference surface values come from experimental structures, while a design's come from a predicted complex.